A newsroom's fact-sheet agent has no API keys in its sandbox at all. Its helper script signs in to Claude's API with an access token, and the developer concludes that the sandbox restrictions she has heard about concern other teams.

They can concern hers too. In Claude Managed Agents (beta), the Claude API rejects some calls from cloud sandboxes with `limited` networking when `allowed_hosts` lets code reach `api.anthropic.com`. These restrictions reach beyond API keys: Claude API access tokens and other Claude credentials can also fail on the restricted calls. Using a token from another Claude organization in sandbox code is one of the affected cases.

Her audit should therefore cover every Claude credential that sandbox code uses, whatever its kind. Where the token-authenticated script makes a restricted call, she moves that call out of the sandbox.